**What a memory store record shows on Amazon Bedrock**

A developer inspecting a Managed Agents memory store (a named container of agent memories) on Amazon Bedrock can see its shape in the sample successful response. Three fields end in `_at`: `created_at`, `updated_at` and `archived_at`. The keys `id`, `name`, `description` and `type` hold strings in the sample, and `backend`, `created_by` and `metadata` hold objects. The last of the eleven keys is `resource_arn`. This 200 response belongs to the beta endpoint Retrieve a Memory Store, `GET /anthropic/v1/memory_stores/{memory_store_id}`.